**Where do I start Ping SSO setup in Claude?**

The address depends on the kind of organization you have:

- Claude Team and Enterprise plans: claude.ai/admin-settings/identity
- Console organizations: platform.claude.com/settings/identity

Both lead to the Identity and access settings, where you begin the single sign-on (SSO) setup flow, known as the WorkOS setup flow. Leave it open next to your PingOne or PingFederate admin console while you work, since you move between the two. In a PingOne setup, for instance, you copy the ACS URL and Entity ID from the WorkOS flow into PingOne, then upload the PingOne IdP (identity provider) metadata back into the WorkOS flow when it prompts you.